**Where Claude's guidance for drafting a small business owner's email replies is kept**

A small business owner who has Claude draft email replies needs those drafts to read as the owner's own, because each one is sent under the owner's name. Anthropic wrote down how Claude should handle that job in a reference document on reply drafting. The document is `reference/reply_drafting.md`, part of the inbox-manager skill in the Small Business plugin, published in the anthropics/knowledge-work-plugins repository on GitHub.